**Finding locked built-in plugins and a noun's callers**

Someone wondering which built-in Claude Code plugins their organization has locked on or off can open the Built-in tab of `/plugin`, where those plugins appear in groups under plain names. An author of a mod (extension code in a plugin) who provides a noun, a callable thing with methods, can see the mods calling it in the `Used by` row. Version 2.1.333 brought both on November 30, 2026.